**Q: Can every Claude Enterprise organization add plugins to a Bundle through the Claude Tag API, provided the key has the right scope?**

Not every one. Some organizations can't add plugins to a Claude Tag Bundle, which is what gives Claude tools in the Slack channels and workspaces it's attached to. These are called organizations with restricted changes, and they include organizations that store data outside the US.

Being on Claude Enterprise is required for the Claude Tag API, which is in beta, and `write:claude_tag` is the scope for changing plugins, but the restriction concerns the organization. It also matters when you remove things: an organization with restricted changes might be unable to add any removed plugin back through the API. Find out whether yours is restricted before building a pipeline that edits plugin lists.